**Parallel tool calls: not always used by Claude**

Parallel tool calling means that Claude places several tool requests in one assistant message so that they can run simultaneously. The Claude Academy course "Claude with Amazon Bedrock" notes that some versions of Claude don't do this as much as a developer would expect. Given two independent calls, those versions often make them sequentially, one and then the other, which is less efficient than making both at once. Implementing a batch tool, one that invokes multiple other tools, raises the chances of grouped calls.